When a backlog of bugs has piled up and you want several of them fixed at the same time, watching each fix individually would eat your attention. The way to avoid that in Claude Code is to give each issue to Claude as a separate task and have them run side by side in the background, each proceeding on its own. This is what Claude Code cloud sessions are suited for: they run on cloud infrastructure, not on your computer, and work from your GitHub repositories.